**Passing a tenant ID or other header to a remote MCP server**

A remote Model Context Protocol (MCP) server may require headers beyond the ones used for sign-in, a tenant ID being one example. Claude's custom connector setup handles this for Pro and Max users and for Team and Enterprise owners alike. Before finishing with "Add," look under Other options and click "Add extra header."